**I'm setting up a Claude Managed Agents toolset from Go, and I expected one generic struct for tool config entries. How are they actually typed?**

Each entry is typed by tool. In Managed Agents (beta), the `agent_toolset_20260401` toolset has an array of per-tool settings called `configs`, spelled `Configs` in Go and C#. The Claude SDKs model an entry as a union that has one member for every built-in tool, such as `bash`, `read` or `web_fetch`, and `type` (`Type` in Go and C#) is the discriminator. When your SDK expects typed values instead of plain dictionaries or hashes, that union is the array's element type. So pick the member type belonging to the tool you are configuring and construct the entry from it.